When work resumes on a Claude project that was archived, or when it needs to be deleted (which is impossible while it stays archived), the project has to be made active first. One route is to open the project, use the "..." button at the upper right and confirm. The other goes through the archived projects tab, where the project's "..." menu offers "Unarchive."